A librarian asks Claude in Chat to read a report at a link on a site her agency permits, but the link forwards to a different host and the page never loads. The network administrator investigates.

In Chat and Cowork in Claude Desktop on Claude for Government, every web page fetch is checked against the agency's egress allowlist, its list of permitted destinations, before the request is made. Redirects are re-checked on each hop, so allowing the first host is not enough when the link forwards elsewhere.

The administrator manages the entries under **Allowed network hosts** on the Config page. Entries match by name, not by the address a name resolves to. The second host therefore needs an entry matching its own name, even if it resolves to the same address as a host that is already allowed.